**Anatomy of `output_config.format`**

Two fields make up `output_config.format` when it requests structured outputs, Claude's schema-following responses, from the Messages API. `type` is the string `"json_schema"`, and `schema` holds the JSON schema. The enclosing `output_config` is a top-level key, a sibling of `model`, `max_tokens` and `messages`.

```json
{
  "model": "claude-opus-5-6",
  "max_tokens": 1024,
  "messages": [{"role": "user", "content": "Extract the sender: Ana Ruiz asked for pricing."}],
  "output_config": {
    "format": {
      "type": "json_schema",
      "schema": {
        "type": "object",
        "properties": {"name": {"type": "string"}},
        "required": ["name"],
        "additionalProperties": false
      }
    }
  }
}
```